When Claude requests a tool from a Model Context Protocol (MCP) server, the Python application has to send the server the tool's name and the input parameters that Claude supplied, then collect the result. A client wrapper class does this by awaiting the MCP Python SDK session (the connection to the server) with the name as a string and the inputs as a dict. The Claude Academy course "Introduction to Model Context Protocol" implements that step as the `call_tool()` method:

```python
async def call_tool(
    self, tool_name: str, tool_input: dict
) -> types.CallToolResult | None:
    return await self.session().call_tool(tool_name, tool_input)
```